`aiplatform.eu.rep.googleapis.com` and `aiplatform.us.rep.googleapis.com` receive inference traffic from Claude Desktop on third-party (3P) in the `eu` and `us` multi-regions. For `global`, the destination is `aiplatform.googleapis.com`, while a single region follows the pattern `<region>-aiplatform.googleapis.com`. Setting `inferenceVertexBaseUrl` swaps in that URL's host instead. A firewall needs the matching host when the configured inference provider is Google Cloud's Agent Platform.